**Where's the list of members who have the Claude Code remote-machine sign-in, and where's the switch to disable it?**

Neither exists. When people use Claude Desktop SSH sessions with a Claude account, Desktop can sign Claude Code in on the remote machine. Not every plan and organization gets that sign-in for remote machines, and an admin can't list which members have it. Plan for each sign-in to last up to 30 days.

No setting turns off only the Claude Code sign-in for remote machines. What you can do is end all of a member's sign-ins to your organization, remote machines included, for example with **Sign out everywhere** in the member's row menu under **Organization settings > Members** at claude.ai.